**Which models can show progress updates if we call Claude directly or through Google Cloud? We may also use Foundry hosted on Anthropic.**

The same nine models work in all of those places. Progress updates, Claude's short notes between tool calls, are in beta on the Messages API for the Claude API, Claude Models on Google Cloud (Anthropic managed and Google managed alike) and Microsoft Foundry (hosted on Anthropic), with these models:

* Claude Fable 5.2, Claude Fable 5.1 and Claude Fable 5
* Claude Mythos 5.2 and Claude Mythos 5.1
* Claude Opus 5.6 and Claude Opus 5.5
* Claude Sonnet 5.6 and Claude Sonnet 5.5

Set `thinking.display` to `"updates"` and send the `thinking-display-updates-2026-08-18` beta. Foundry hosted on Azure has a shorter model list.